The class that creates a Claude API client in the Anthropic Java SDK is not the class that the variable is declared as, and the two sit in different packages. A file that declares and builds a client therefore carries two import lines. Creation, through `builder()` or `fromEnv()`, comes from `com.anthropic.client.okhttp.AnthropicOkHttpClient`. The declared type comes from `com.anthropic.client.AnthropicClient`.

```java
import com.anthropic.client.AnthropicClient;
import com.anthropic.client.okhttp.AnthropicOkHttpClient;

AnthropicClient client = AnthropicOkHttpClient.builder()
    .apiKey("your-api-key")  // only when a specific key must be injected
    .build();
```